**Q: How do I see which GitHub repos a Claude Tag Bundle lets Claude work with?**

Call Get Bundle Repositories, one of the Claude API's beta organization endpoints for Claude Tag:

```
GET /v1/organizations/claude_tag/bundles/{bundle_id}/repositories
```

It returns the GitHub repositories that the Bundle grants Claude write access or read-only access to, listed by their current names. Two kinds of access are absent from the response. One is access to a personal account's repositories. The other is access that Claude's GitHub App cannot use now. Because of those two omissions, the response can show less than everything the Bundle grants.